`disable_parallel_tool_use` is a Claude API setting that turns off parallel tool use. It is placed inside the `tool_choice` field of a request, with this value:

```
disable_parallel_tool_use: true
```

With the setting in place, Claude uses at most one tool. Anthropic added the option to the API on October 3, 2024.